Kofi, a JavaScript developer, is sketching a small team bot for Zoom. His notes list three separate chores: handling authorization, receiving event notifications and calling the API. He wonders whether one library covers all three.

Zoom's Rivet does. The `rivet-javascript` repository (https://github.com/zoom/rivet-javascript) is the Rivet API library, and it combines auth, webhooks and API access. To see it in a working project, Kofi can read `rivet-javascript-sample` (https://github.com/zoom/rivet-javascript-sample), a standup bot built with Rivet, which is close to the kind of bot he has in mind.

Both repositories are official Zoom ones. They sit in the REST API table of `skills/general/references/community-repos.md`, a file in the Zoom plugin at `partner-built/zoom-plugin` in Anthropic's `knowledge-work-plugins` repository.